A request to `claude-fable-5-2` that doesn't choose an effort level runs at `high`, because that value is the default for Claude Fable 5.2. It is also the recommended starting point when sweeping effort levels in evals after a migration from Claude Fable 5.1. Lower levels such as `medium` and `low` are selected through the effort parameter, the setting that governs how deeply Claude Fable 5.2 thinks.